**New to evaluating LLM output here. For a batch of legal summaries from Claude, what am I checking under "conciseness" and "consistency"?**

Conciseness looks at one summary against its document. The summary should condense the legal document to its essential points without losing important details, so both padding and dropped essentials count against it. Consistency applies when you summarize multiple documents, and it looks across the batch. Claude should keep the same structure and approach in each summary. As an example, if you summarize a set of sublease agreements and the layout shifts from one to the next, consistency suffers even when every individual summary is suitably brief.